**`429 Too Many Requests` and its headers (Plugins API)**

`429 Too Many Requests` is what the Claude Enterprise Plugins API returns to a request over one of its rate limits. The response has a `retry-after` header whose value is a number of seconds to wait. Responses also include `anthropic-ratelimit-requests-*` headers, which describe the limit that applies to the request. On marketplace validation they describe the 10-per-minute validation limit, and on a `429` they describe whichever limit turned the request away.